**Decision guide: do you need to save the Unified Claude switch?**

This guide is for administrators of Claude Desktop 3P who configured chats and tasks with the earlier switches in the Enterprise Admin Console. The **Unified Claude** switch now takes the place of three of them: **Chat**, **Advanced file analysis**, and the switch that set `coworkTabEnabled`, which the console no longer shows. Unified Claude is the combined experience for chats and longer tasks, on by default in current versions of Claude Desktop.

Until you save the new switch, your earlier settings determine what members get in current versions of the app. Find your case below.

**Chat or tasks were on, and you want members to have both.** They already get Unified Claude, with tasks.

**Chat was on, and you had turned off the switch that set `coworkTabEnabled`.** That earlier choice doesn't hold tasks back. Members get Unified Claude with tasks, so decide whether to leave it that way or turn Unified Claude off.

**Only Code was on, with chats and tasks turned off.** Nothing is required of you. Members keep only Code, and the console keeps Unified Claude off for them with no end date.

**You want to make an explicit choice.** Open **Organization settings > Desktop 3P > Capabilities**, set **Unified Claude** under **Allowed surfaces**, and click **Save changes**. This sets `desktopHome` to `standard` or `off`. Off removes the Claude tab and leaves Code as it was.

**One group needs a different answer.** Use that group's permission policy, which holds the settings that differ for the group and has a **Unified Claude** switch of its own.